**Q: Our team lives in email, and I worry about security tools that slow everyone down. How does Doppel describe its inbox protection?**

Doppel's inbox protection is called Email Security. On its Claude Marketplace listing, Doppel describes this as "self-healing email security that catches and takes down sophisticated threats while keeping business moving." By Doppel's account, then, the product both detects threats and takes them down, and it is meant to do so while normal work continues. Email Security is one of three defenses in Doppel, a social engineering defense platform powered by Claude, alongside Digital Risk Protection and Human Risk Management.